**Recipe: a library-catalogue lookup with Zod in TypeScript**

Suppose a library's chat assistant needs to tell patrons whether a title is on the shelf. The tool runner in Anthropic's TypeScript SDK, a beta feature, can execute the lookup when Claude asks for it.

**Ingredients:** the `@anthropic-ai/sdk` package and Zod at version 3.25.0 or higher. Zod is required because this recipe uses `betaZodTool()`, the recommended way to write type-safe tools. A project that avoids Zod can use `betaTool()` with a JSON Schema definition instead.

**Step 1.** Import `betaZodTool` from `@anthropic-ai/sdk/helpers/beta/zod` and give it four fields: `name`, `description`, a Zod schema as `inputSchema`, and an async `run` function that returns the result.

```typescript
import Anthropic from "@anthropic-ai/sdk";
import { betaZodTool } from "@anthropic-ai/sdk/helpers/beta/zod";
import { z } from "zod";

const client = new Anthropic();

const findBookTool = betaZodTool({
  name: "find_book",
  description: "Check whether the library holds a title",
  inputSchema: z.object({
    title: z.string().describe("The book title"),
    format: z.enum(["print", "ebook"]).default("print").describe("Edition format")
  }),
  run: async (input) => {
    return JSON.stringify({ title: input.title, available: true });
  }
});
```

**Step 2.** Call `toolRunner` and await it. The value you get back is the final message.

```typescript
const finalMessage = await client.beta.messages.toolRunner({
  model: "claude-opus-5-6",
  max_tokens: 1024,
  tools: [findBookTool],
  messages: [{ role: "user", content: "Do you have Middlemarch in print?" }]
});
```

**Step 3.** Read the answer out of `finalMessage.content`, which holds content blocks. Keep the ones whose `type` is `"text"` and print their `text`:

```typescript
for (const block of finalMessage.content) {
  if (block.type === "text") {
    console.log(block.text);
  }
}
```